Organizations that renewed a private root certificate authority (CA) and hold cross-certificates between the old and new roots were affected by Claude Desktop v4.16336.0, released on 2026-11-03 with Claude Code 2.1.317 bundled. Sessions stopped taking those cross-certificates into account. Where a proxy's or gateway's issuing CA points to one by serial number (the Authority Key Identifier), put that issuing CA in the certificate store. Without it, requests can end in the error `UNABLE_TO_GET_ISSUER_CERT_LOCALLY`.